**Worked example: a four-person team prepares a monthly review in Ambiguous**

Suppose four colleagues want an AI coworker's help with a spreadsheet and a slide deck for a monthly review. They are considering Ambiguous, a workspace for human-AI collaboration that is available as a plugin in the Claude marketplace. In Ambiguous, an AI coworker is an agent that works alongside the team.

**Step 1: check the cost condition.** The Ambiguous listing says that all 17 apps are free for teams of up to five. Four is within that limit.

**Step 2: pick a way to ask.** The listing names four ways to reach an AI coworker: an email, a chat message, an assigned task, or an @mention in a comment. The team lead in this example assigns a task. A teammate with a follow-up question could @mention the AI coworker in a comment.

**Step 3: match the work to tool names.** The plugin's tool list includes names that correspond to each part of the job:

- A new tab for the month: `add_sheet_tab`
- The month's figures as rows: `add_sheet_rows`
- An extra column for totals: `add_sheet_column`
- A conditional format, meaning cell formatting driven by a rule: `add_conditional_format`
- A summary slide: `add_slide`
- An attachment on the task: `add_task_attachment`
- A reaction to a comment on the task: `add_task_comment_reaction`

This matching goes by name alone. Four of the seven tools concern the spreadsheet, one concerns slides, and two concern the task.